**Q: The `thinking` blocks I get from Claude Sonnet 5.5 under `between_tools` only hold short summaries. Does the model lose detail when I send those back?**

No, provided you return them untouched. `thinking: {"type": "between_tools"}` removes up-front thinking, but Claude Sonnet 5.5 still writes notes between tool calls. A note longer than a sentence or two comes back as a `thinking` block, and what you can read in it is a summary.

Include each block, unchanged, with the rest of the assistant turn in your next request. A block passed back that way gives the model the full note it wrote, not the summary you saw. Don't edit or trim the blocks when you rebuild the conversation history.